At an architecture practice, a developer named Amara wants her Model Context Protocol (MCP) server to let an assistant work with project drawings the way a person works with folders, limited to one project's area. Today she fakes this with a pile of custom tools and wonders which community group thinks about such things.

The group to follow is the MCP File Uploads WG. Its work covers scoped file operations and filesystem-like resource semantics, meaning resources that behave more like a filesystem. The MCP roadmap places that work in the Improved Primitives priority area, the same one under which it names the MCP Core Primitives Working Group, and the Core Primitives charter lists File Uploads as a related group. The division is practical: Amara's folder-style idea matches the File Uploads WG, while Core Primitives currently focuses on tool result shape, stability and audience.